**`${CLAUDE_PLUGIN_DATA}` in a copied hook**

`${CLAUDE_PLUGIN_DATA}` is the variable for a plugin's data folder, and it has to go when the plugin's hook is copied into Claude Code managed settings on a Claude Desktop SSH remote machine. Take out every hook argument that contains it. The script then creates a folder in `$HOME` and uses that in place of the variable or the removed argument. Users can change the files in this folder, so the hook's decision must not rest on them.